Per-model totals for a `query()` call in the TypeScript Agent SDK span more than the main loop. Subagent calls count, and so do internal calls such as compaction and Workflow agents, since the totals take in each model call made through the query pipeline. Certain helper calls outside the pipeline are left out, token-counting requests among them. The totals are on `SDKResultMessage` under `modelUsage`.

```typescript
import { query } from "@anthropic-ai/claude-agent-sdk";

for await (const message of query({ prompt: "Hello" })) {
  if (message.type === "result") {
    for (const [model, totals] of Object.entries(message.modelUsage)) {
      console.log(model, totals);
    }
  }
}
```